The Get Connector Usage endpoint of the Claude API (`GET /v1/organizations/analytics/connectors`, beta) normalizes connector names before reporting them. Names come from various sources and can differ in form, so the endpoint maps them to a common name: "Atlassian MCP server" and "mcp-atlassian" both show up as "atlassian". The endpoint serves organizations on a Claude Enterprise plan and requires a key with the `read:analytics` scope.